`~/.claude/cache/changelog.md` and `~/.claude/policy-limits.json` can be deleted with no loss: Claude Code refreshes the cached changelog in the background and the cached policy settings automatically. `~/.claude/remote-settings.json` is the cached copy of your organization's server-managed settings, and Claude Code re-fetches it the next time it starts. Deleting `~/.claude/debug/`, `~/.claude/plans/`, or `~/.claude/shell-snapshots/` loses nothing user-facing.